A quality manager wants to see at a glance how much of the plant's data joined and which corrections are worth approving. The data quality report from the `data-consolidate` skill in Claude for Manufacturing is laid out for that. It is an HTML page in the house artifact style (`../../shared/artifact-style.md`) that uses a freshness banner, stat tiles for rows in versus rows joined, a status pill per mismatch class, and a proposal block for anything awaiting a yes.

A mismatch class is a category of records that failed to join. Each one gets a block headed by its plain-language name with the number in brackets, such as "Format drift (class 2)". The block shows the count, example rows, and how many records would join if the fix were applied.